Dele edits webinar recordings for a trade association. He typed 44100 into his playback command out of habit, and he suspects that number is wrong for the raw file his colleague captured from a live session.

His suspicion matches a warning in the Zoom plugin's raw audio capture guide, in Anthropic's knowledge-work-plugins repository. The guide says that a wrong sample rate in FFmpeg comes from assuming 44100 Hz instead of 32000 Hz, the rate it lists for raw audio from the Zoom Video SDK on Windows. The fix is to pass the correct rate through the `-ar` flag, which sets the sample rate. The guide writes it as `ffplay -ar 32000 ...  # Not 44100!`, and its full playback command for a mono file is:

```cmd
ffplay -f s16le -ar 32000 -ac 1 audio.pcm
```

In capture code, `GetSampleRate()` on the `AudioRawData` object reports the rate, usually 32000.